**Q: I deleted all my chats in Claude for M365, so the notes it saved about me are gone too, aren't they?**

No. Memory notes live in a separate store on your device, `claude-memory`, and deleting saved conversations does not delete them. A note is kept until it is deleted or the browser profile is wiped.

The add-in has no setting to view or delete notes. Claude itself can delete one, for example when you ask it to forget something. You also get a chance at the moment a note is written: when Claude saves one, the chat shows a notice with an Undo button, which removes the note or restores its earlier text.